**Thinking defaults without `clear_thinking_20251015`**

`clear_thinking_20251015` is optional in a Claude API request, and leaving this beta context editing strategy out means the model class decides what happens to earlier thinking:

| Class | All prior thinking kept | Only the in-progress turn's thinking kept |
| --- | --- | --- |
| Opus | Claude Opus 4.5 and later | Claude Opus 4.1 and earlier |
| Sonnet | Claude Sonnet 4.6 and later | Claude Sonnet 4.5 and earlier |
| Haiku | Claude Haiku 5.5 and later | Claude Haiku 4.5 and earlier |
| Fable and Mythos | Every model | None |